**`shared/artifact-style.md` as the only home for CSS**

`shared/artifact-style.md` holds all CSS and component detail for the Claude for Manufacturing plugin, so that the style rules do not make the skills' SKILL.md files grow. A skill's delivery step is a single line: "Render the report using the house artifact style," which links to `shared/artifact-style.md` relative to the skill's own folder and names the components that the skill uses.